Two Owners at a publishing house on a Claude Team plan have each added company-wide rules for Claude over the past year. One line demands brief answers, a later line asks for exhaustive detail, and a third mentions an imprint that closed. Editors complain that reply length is unpredictable. The trouble is in the organization instructions, which Owners and Primary Owners on Team and Enterprise plans set for chat, Claude Cowork, and Claude Code. When these instructions contradict each other, Claude may not follow either one reliably. An Owner should read the full text as a whole, keep one length rule, and click "Save changes." The closed imprint should go too: organization instructions deserve regular review as needs change, and removing outdated ones keeps Claude's responses focused.